The "Refusal responses" reference from Anthropic covers the shape and the timing of a refusal on Claude Platform. A refusal is what an application gets back when a Claude model declines a request. On shape, the reference describes the fields that a refusal has. On timing, it describes when a refusal arrives. A developer writing code to recognize declined requests uses it for both details.